Exact traffic figures aren't needed to ask for more capacity on Claude Platform on AWS, but no field may be left blank. Estimate your peaks for **Peak tokens per minute**, give whole US dollars in **Expected monthly spend**, pick the models in **Which models?**, and enter a single address in **Contact email**. A request for a higher usage tier or spend cap belongs in **What are you building, and why do you need higher limits?**, next to the use case. These fields make up the Claude Console's **Request higher limits** form.